A developer maintains a Java trip-planning app and has been picking apart Claude's tool requests by hand, pulling out a city and a temperature unit before calling a lookup. The tool runner in the Anthropic Java SDK (beta) removes that parsing. It is a helper that runs tools when Claude calls them and manages the request/response cycle.

Each tool is built with `BetaRunnableTool.of`, imported from `com.anthropic.helpers.BetaRunnableTool`. The first argument is a class describing the input, and the second is a lambda. That lambda gets an already parsed instance of the class, so parameters are ordinary public fields.

```java
static class GetWeather {
    public String location;
    public String unit;
}

BetaRunnableTool getWeather = BetaRunnableTool.of(
    GetWeather.class,
    input -> BetaToolResultBlockParam.Content.ofString(
        input.location + " in " + input.unit));
```

Here `input.location` and `input.unit` hold the values that Claude supplied in its call.